By default, members of a Claude Team or Enterprise organization who open Settings > Account find the name and email of their Primary Owner. To point members toward a different person or team for questions about access, seats, and managed features, a Primary Owner or Owner can fill that place with other details. Doing so means setting an internal help contact, which members then see instead of the Primary Owner.